**When the client's address leaks into the server**

A developer writing a meeting-notes summarizer points the `ant` CLI at a local server, then relaunches the stack from that same shell. From then on, no message gets an answer.

With the development Docker Compose stack of self-hosted Claude Managed Agents, Compose passes that shell's variables to the server. If `docker compose up` runs where `ANTHROPIC_BASE_URL` is `http://127.0.0.1:8400`, the server's own address, the server calls itself instead of the Claude API. The readiness check then stays `degraded`, or every turn fails.

Switch to a terminal where the variable isn't set and run:

```bash
docker compose up -d
```

Keeping one terminal for `docker compose` and another for `ant` prevents a repeat. If the variable wasn't the cause, `docker compose logs -f cma-server` shows what failed.